A construction-estimating agent is changing hands, and the outgoing engineer is writing handover notes. One item is awkward: the agent summarizes old turns while keeping a verbatim tail, this costs reasoning on Claude Opus 5.5, and the team accepted it.

Preserved thinking on the Claude API invalidates `thinking` blocks once earlier history is edited. Keep-tail compaction has no natural append-only form without the `compact-2026-09-04` beta, so here the outcome is a decision. Such a cause is recorded as *measured and decided*, with the `prefix_mismatch_behavior` value chosen and what keeping the shape costs:

```text
Cause: keep-tail compaction (no append-only form without the beta)
Status: measured and decided
Setting: prefix_mismatch_behavior = "drop_block"
Cost: <conversations affected, turns of reasoning lost>
```

With the setting and the measured cost written down, the next engineer has no need to reopen the question.